**Following dark mode and fullscreen changes from an MCP widget**

A user may toggle dark mode or expand to fullscreen while an MCP app widget is on screen, so the widget needs both an initial reading of its host's context and live updates afterward. The initial reading should happen only after `connect()`. According to the messaging reference in Anthropic's `build-mcp-app` skill (`mcp-server-dev` plugin), the `@modelcontextprotocol/ext-apps` `App` handles the subscription with `app.onhostcontextchanged` and the read with `app.getHostContext()`.

```js
app.onhostcontextchanged = (ctx) => {...}
await app.connect();
app.getHostContext();
```